The prefix check, which tests whether anything before a thinking block changed after the model produced it, sets rules for code that builds its own Claude Fable 5.2 or Claude Mythos 5.2 requests. To stay unaffected, that code must:

- keep `system` and `tools` the same for the whole conversation;
- only add to `messages`, never changing, reordering, or removing an earlier message;
- send each assistant turn back exactly as the Claude API returned it, with every block in the same order.

A request that fails the check gets a 400 error.